**Where to find timing figures for a Managed Agents thread**

Startup, active and duration figures in seconds accompany a thread when a session's threads are listed on the Claude API's Managed Agents beta. The example response of List Session Threads (`GET /v1/sessions/{session_id}/threads`) names them `startup_seconds`, `active_seconds` and `duration_seconds`. A client that needs a thread's timing reads these three values from the object called `stats` on that thread.